# What comes after setting up the self-hosted Agent Proxy

The self-hosted Agent Proxy, in public beta, serves Claude Code self-hosted environments. It runs alone on its own Linux VM or Kubernetes pod, and the environment's runners are given its address so that sessions reach allowed hosts through it. Once setup is finished, three further subjects are data, credentials and production deployment.

## Data that goes to Anthropic

Hosting the proxy yourself does not mean that Anthropic receives nothing from it. The proxy reaches the Anthropic API and sends Anthropic some data. Understanding that data means looking at the data flow, request checks, API calls and GitHub traffic. Three mechanisms limit what Anthropic receives from the Agent Proxy:

* redaction
* request hooks
* secret references

## Credentials

Some hosts that sessions call need a sign-in, and the Claude Tag bundles that allow those hosts carry a credential where one is needed. Credential handling in the Agent Proxy has four parts: secret references, the secrets file, cloud secret managers, and the AWS and Google Cloud identities that belong to the proxy itself. Secret references therefore appear under two subjects. They are a credential feature, and they are also one of the three ways of limiting what reaches Anthropic.

## Production deployment

Taking the Agent Proxy to production raises four topics. The first is runner registration. The second is paths around the proxy. The third is the set of limits on git and GitHub, and the fourth is Kubernetes. Registration already comes up during setup. Unless a runner registers directly, you confirm that it registers through the proxy by running this command in a session with no repository:

```bash
claude self-hosted-runner decode-token
```

The expected answer is `this is a proxy session token` instead of printed claims.